A mobile app developer new to Claude has three questions jotted on a sticky note: how a certain request parameter works, how other people approach a project like his, and why one particular example notebook confuses him. He is unsure whether all three belong in the same place.

They don't, according to the Issue & Contribution Guidelines for Claude Cookbooks (anthropics/claude-cookbooks on GitHub), which sort usage questions by type. API/SDK questions should be checked against the Claude Documentation at docs.claude.com first, which covers his parameter question. General help belongs in the Discord community at anthropic.com/discord, the place for his broader question. A specific cookbook issue, like his confusing notebook, should be opened as an issue that references that notebook.